**Worked example: auditing a Claude Enterprise IP allowlist**

A network team wants a report that compares its Claude Enterprise organization's IP allowlist, the address ranges permitted to connect, with its own inventory. The goal is to spot ranges that are no longer used. The Admin API's beta IP allowlist endpoints suit this job, because they let an organization's systems read the list for audits and later replace it.

**The key.** The team asks the primary owner to create an Enterprise Admin API key in claude.ai, inside the organization being audited. Such a key can reach only that organization's list. Three scopes permit the read: `read:ip_allowlist`, `write:ip_allowlist` and `read:org_audit`. The second also allows replacing the list and the third also exposes other organization data, so the team chooses `read:ip_allowlist`.

**The host.** The allowlist is on, so the report must run from an address that is on it. IPv4 and IPv6 are listed separately, and the team confirms that the range for the family its host uses is present.

**The read.** With the key in `ANTHROPIC_API_KEY`, this Python SDK code sends `GET /v1/organizations/ip_allowlist`:

```python
import anthropic

client = anthropic.Anthropic()
allowlist = client.beta.organization.ip_allowlist.retrieve()

inventory = {"198.51.100.0/24"}
for ip_range in allowlist.ip_ranges:
    if ip_range not in inventory:
        print(f"not in inventory: {ip_range}")
```

The response has type `ip_allowlist` and three other fields: `ip_ranges`, the `ip_ranges_version` string that identifies the list, and `enforcement`. If `ip_ranges` holds `198.51.100.0/24` and `203.0.113.0/24`, the report flags `203.0.113.0/24`. Removing that range would take a key with `write:ip_allowlist`.